Company-wide AI adoption for 1200+ team members is the subject of one of Anthropic's customer case studies, and the tool behind it is Claude. The customer is an Asia Pacific firm in the professional services industry whose business is data analytics and AI consulting, a field in which the case study describes it as a global leader. That firm is Quantium.